An aquarium stocking assistant should ask a stronger model before recommending tank mates, but the request that tries to require this comes back with a 400 error.

The advisor tool (Claude Messages API, beta header `advisor-tool-2026-03-01`) can't be forced through `tool_choice` when the executor model rejects forced tool use or the request uses manual extended thinking. Prompting is the fallback. Opus executors take Opus-specific prompting and should not be nudged. Other executors take the mid-conversation nudge, a short reminder sent as its own user message after the tool results, as in this Python loop excerpt:

```python
NUDGE_TURN = 2
NUDGE_TEXT = "You have not consulted the advisor yet. Call advisor before committing to an approach."

if turn == NUDGE_TURN - 1 and not advisor_called:
    messages.append({"role": "user", "content": NUDGE_TEXT})
```

Skip the nudge if the system prompt already urges restraint. Neither approach guarantees a call, so measure how often `server_tool_use` blocks named `"advisor"` appear.